Keeping Claude away from GitHub's write tools can be done per person or for all users of a connector. On a GitHub connector already added to Claude, each person opens the connector's page and marks those tools **Blocked** under **Tool permissions**. To have GitHub's MCP server allow only read-only tools for everyone, without registering a GitHub App, add the custom connector with the base URL `https://api.githubcopilot.com/mcp/` and a **Custom header** whose value is `true` and whose name is `X-MCP-Readonly`.